**Logging every error response from the Claude API in one place**

A shared logging routine usually doesn't care whether the status was 400, 429 or 500. These constructs accept any Claude API error response, and the last column shows how error events inside a stream are handled:

| SDK | Any error response | Error event in a stream |
| --- | --- | --- |
| Java | `AnthropicServiceException` | same class |
| PHP | `APIStatusException` | same class |
| Ruby | `APIStatusError` | same class |
| Go | `errors.As(err, &apierr)` | `errors.As(stream.Err(), &apierr)` |
| Rust | `CallError::Api(error)` | `StreamError::Event(error)` |

For Go, declare `apierr` as a `*anthropic.Error`. Streaming code in Go and Rust needs both checks.